Claude Enterprise Analytics API data arrives on two schedules. Cost and usage data typically lands within about four hours, occasionally taking up to 24, and it can be revised until seven days after the end of the month it belongs to. For final monthly totals, wait until that window closes before querying the month. Engagement endpoints, such as users, skills, plugins and connectors, update daily with a lag of roughly one day.